**Q: I asked Claude to change my Android home screen widget, but the old version is still running and it says "Update." I thought edits applied automatically?**

Usually they do, with exceptions. A custom widget in Claude for Android (beta on Pro, Max, and Ultra) shows "Update" and keeps running the old version until you update it in two situations:

- The widget has a scheduled task, a recurring job that Claude set up to supply its content.
- You asked for the change on another device, and the widget uses a connected app, uses Claude, or sends your text to a website.

Separately, a new version that needs more access than the old one asks you before it updates.